`$client->beta->sessions->resources->list` returns the resources attached to a Claude Managed Agents (beta) session in a `data` array. PHP code reads the ID of a mounted GitHub repository from that array, for example as `$listed->data[0]->id`. Index 0 is right only when the repository is the first entry, and entries of type `memory_store` have no id at all.

```php
$listed = $client->beta->sessions->resources->list($session->id);
$repoResourceId = $listed->data[0]->id; // first entry must be the repository
```